With a deadline close, a startup CTO proposes reading the newest Zoom SDK release notes, fixing whatever they mention and shipping straight to production. The app is many versions behind.

The SDK Upgrade Workflow in the partner-built Zoom plugin (anthropics/knowledge-work-plugins repository) ends with three operating rules, and the proposal conflicts with each:

- "Never assume only latest release notes are sufficient."
- "Always process intermediate releases between customer version and target."
- "Prefer smallest-risk path over fastest path for production upgrades."

The workflow is intended for cases where breaking changes may exist between the current and latest versions, and its aim is low regression risk. Following it, the team records every release after its production version up to the target, notes the breaking changes and migration actions of each, and upgrades in validated hops from version to version.